"If our answer raised questions, how would we even hear about it?" asks the developer of a tax-preparation chatbot, two days after replying to Anthropic's report of possible misuse. The report itself shows as closed.

Under Enterprise Frontier Safeguards (beta), that report is a Safety Case, and a valid Safety Case Response closes it. The response can't be added to later. Should Anthropic need more information about the response, it reaches you in one of two ways: it sends a Safety Notice, or your Anthropic account team contacts you.

Safety Notices can be polled for, so the developer can schedule a job that checks for them and passes anything new to the people who investigated. Messages from the Anthropic account team should reach those same people, since a follow-up may come by either route.